# Troubleshooting signing in with Claude (beta)

These entries apply to signing in with Claude, a beta service in which behavior can change.

**The person isn't asked to sign in again.**
Neither `prompt=login` nor `max_age` forces a new Claude sign-in. An app that wants to know how recent the sign-in was should read the `auth_time` claim, which tells when the person last signed in.

**The discovery document seems to rule out pushed requests.**
The document reports `request_uri_parameter_supported` as `false`. That value means `auth.claude.com` won't fetch an authorization request from a URL that you host. It doesn't disable the pushed authorization request (PAR), in which the app sends its parameters in a request body to the PAR endpoint. Take the `request_uri` that the endpoint returns and place it in the authorization URL. Without a preceding PAR, omit `request_uri`.

**The app gets no refresh token.**
A refresh token comes from the `offline_access` scope and represents the other scopes that the app requested. Open the app's **Permissions** tab, turn on **Offline access**, and then request the scope. A newly created sign-in app begins with `openid`, `email`, and `profile` turned on, so this is a separate step.

**The approval page shows no organization choice.**
This is expected when the request contains only sign-in scopes (`openid`, `email`, `profile`, `offline_access`) and has no `connection_type`. Such a request needs no organization. Every other request, Linked billing included, needs one of the person's Claude organizations.

**Someone outside your organization can't sign in.**
Look at the app's **Who can link** setting. Even though a sign-in request needs no organization, that setting can restrict sign-in to members of your organization.